Nadia, who manages app integrations for a nonprofit, searches a role's permissions for an OAuth scope written as a URL, with a colon and slashes. The exact-match search finds nothing, and she nearly concludes that the role lacks the scope.

The response of the Claude API's List RBAC Role Permissions endpoint, `GET /v1/organizations/rbac_roles/{rbac_role_id}/permissions`, does not show such a scope verbatim. In a `connector_scope` resource, `scope` is the OAuth scope that the role may receive when tokens are minted for the connector. It follows the same encoding rule as `tool_name`: a value with characters outside `[a-zA-Z0-9_-]`, or one colliding with a reserved form, appears server-encoded in a stable `{prefix}_{32-hex}` form. OAuth scopes routinely contain `:` and `/`, so most appear encoded.

Nadia filters by `connector_id` and reads the prefixes instead. The RBAC Roles API serves Claude Enterprise organizations only.